# Design note: moving a profile-based deployment from Amazon Bedrock to Claude Platform on AWS

**Context.** Our Claude Desktop on 3P devices authenticate to Amazon Bedrock with named AWS profiles. We are moving to Claude Platform on AWS, the Claude API operated by Anthropic and billed through AWS, and we are keeping the profile method. Devices need Claude Desktop 19.9903.0 or later.

**What carries over.** Both providers use the same profile keys, which is why the names contain `Bedrock`. `inferenceBedrockProfile` holds the required **AWS profile name**. `inferenceBedrockAwsDir` (**AWS config directory**) is optional and matters only where config and credentials files aren't in `~/.aws`. `inferenceBedrockAwsCliPath` (**AWS CLI path**) is also optional and holds the absolute path of the `aws` executable.

**What changes.**

- *Model IDs.* Each Bedrock model ID is replaced with a Claude API model ID, such as `claude-sonnet-5-5`.
- *Permissions.* The role behind the profile must receive this provider's policy, the same one used for AWS sign-in. It allows `aws-external-anthropic:CreateInference` and `aws-external-anthropic:CountTokens` on the workspace, `sts:TagGetWebIdentityToken`, and a conditional `sts:GetWebIdentityToken`.
- *Provider.* Under **Developer > Configure Third-Party Inference… > Connection**, **Inference provider** becomes **Claude Platform on AWS**, with **Credential kind** set to **Cloud vendor profile**.

**Rollout.** On a pilot device with the named profile in place, we fill in the connection fields and add at least one entry under **Models**. We run **Test connection**, and after a pass we click **Apply Changes** and **Save & Restart**. We then reopen the window, click **Export**, and push the file by MDM. Every receiving device needs the profile prepared too.

**Known limit.** With an AWS profile, Claude Desktop refuses Code sessions in Windows Subsystem for Linux; those users need another method.